**The `container` parameter on continuation requests**

`container` is the Messages request parameter that names the code execution container to reuse. With programmatic tool calling on the Claude API (code execution tool `code_execution_20260120` or later), the response that pauses for a tool result returns a container ID, and the request delivering that result must pass it back. The API rejects a continuation that has pending programmatic calls and no container ID. In this Python SDK example, `messages` is the history plus the tool result and `tools` is the original tool list:

```python
response = client.messages.create(
    model="claude-opus-5-6",
    max_tokens=4096,
    container="container_xyz789",
    messages=messages,
    tools=tools,
)
```